Caching the prompt, known on the Claude API as prompt caching, targets a workload that reads the same long prompt again on each call. Static content belongs at the front, because anything dynamic placed above the cache breakpoint (the marker for the cached part) reads cold and misses the cache. After caching, the next step is trimming or deferring input that the task doesn't use. A short prompt is the exception: the seconds saved can be too few to see, even where the cost saving is large.